A monorepo for a greenhouse irrigation controller keeps agent how-tos in `packages/api/.claude/skills`, and the developer is puzzled that the agent never picks them up. A teammate also pushed a new how-to while a run was in progress, with no effect.

Claude Managed Agents loads skills from a mounted `github_repository` resource under three conditions:

- The skills are stored in the repository's root `.claude/skills` directory.
- The session runs in a cloud sandbox. This loading applies to cloud sandboxes only.
- The skills exist in the repository state checked out at session start, because discovery runs once per session.

The nested folder has to move to `.claude/skills` at the repo root. The teammate's mid-run addition is not discovered by the running session. A new session finds it, provided the branch or commit chosen by `checkout` (the default branch if omitted) contains it.